The full report viewer in the `/claude-api build-eval` workflow has a narrow legend, and long metric names are cut off with an ellipsis. For that reason a metric's `label` stays at or under 14 characters, while its units, qualifiers and definition move to `metrics.md`. The report also needs to be told which metric columns exist for the Claude app's eval. Both the ids and the labels are declared under `metrics` in the state file `.claude/hillclimb/<flow>/_state.json`, where `<flow>` names the flow under evaluation.